Questions that a business development team answers again and again, paired with the team's best answers, belong in a single external-facing document, and that document should exist before any Claude workflows are built. Claude can produce the first version itself if the team directs it to the relevant product docs and team channels, so manual writing is optional. This ordering, knowledge base first and workflows second, is the recommendation of John Albert, a business development rep at Anthropic, writing in August 2026.